**Q: Can I keep my `AnthropicBedrock` client in Python and point it at Claude Platform on AWS?**

Switch clients for this migration. Claude Platform on AWS has its own platform-specific SDK client, currently in beta, which in Python is `AnthropicAWS`. It takes the place of `AnthropicBedrock` or the Bedrock SDK if you used Amazon Bedrock's `bedrock-runtime` integration. Code written for `bedrock-mantle` replaces `AnthropicBedrockMantle` in the same way.

The Python dependency changes along with the class. Both Bedrock integrations use `anthropic[bedrock]`, while Claude Platform on AWS uses `anthropic[aws]`. After updating the package, create the client like this:

```python
from anthropic import AnthropicAWS

client = AnthropicAWS()
```

Update your model IDs at the same time, since this platform uses plain names such as `claude-haiku-4-5`.